**Q: What did Claude Code 2.1.47 do about launch speed and file suggestions?**

It made two separate performance changes. For startup, the release deferred the execution of SessionStart hooks, and the changelog puts the reduction in time-to-interactive at ~500ms. For `@` file mentions, where you type `@` and Claude Code suggests files, the suggestions appear faster for two reasons: the index is pre-warmed on startup, and Claude Code uses session-based caching with background refresh. Together these shorten both the wait before you can type and the wait for file suggestions once you do.